**Totaling tokens for one Managed Agents session from traces**

To learn how many tokens a Claude Managed Agents session consumed, select the session's OpenTelemetry spans by `anthropic.session.id` and add up usage from two span names. The first is `anthropic.model_request`, covering each model call. The second is `anthropic.session.outcome_evaluation`, which applies when you use outcomes. You need a telemetry destination registered in the Console to receive API-side spans, which are in beta and limited to the Claude API. Treat the result as a monitoring figure, because accounting belongs to the Usage and Cost API.